When a Python program can't reach the Claude API, the original exception behind the failure is still available: the Anthropic Python SDK keeps it in the `__cause__` attribute of the error it raises. That error is `APIConnectionError`. If the problem is that the request timed out, the SDK raises `APITimeoutError`. Since `APITimeoutError` is a subclass of `APIConnectionError`, a handler written for the connection error also catches timeouts.